`processing_status` reports the state of a Message Batch in the Claude API Ruby SDK, and its value is a Symbol. Batch types, such as a result's `type`, are Symbols as well. A check for a finished batch has to use `:ended`, because the string `"ended"` never matches.

```ruby
status = client.messages.batches.retrieve(batch.id).processing_status
status == :ended   # correct
status == "ended"  # never matches
```